**Plugin path variables on Windows**

Plugin path variables in Claude Code, such as `${CLAUDE_PLUGIN_ROOT}`, mostly resolve to forward-slash paths on Windows, in the style of `C:/Users/you/...`. Two cases keep the native backslashes. One is an exec-form hook, meaning a hook that passes its arguments through `args`. The other is a hook that runs through PowerShell. That second case can arise without any explicit choice, because PowerShell is the default shell on Windows when Git Bash isn't installed.